**Questions and answers on Claude Desktop on 3P configuration keys**

These answers concern managed-configuration keys for Claude Desktop on 3P (third-party deployments). Each key named also works with the Admin Console.

*Do Slides and Design have their own keys?*
Yes. `artifactsSlidesEnabled` is "Allow Slides" and `artifactsDesignEnabled` is "Allow Design". The Capabilities category lists them beside `artifactsEnabled` ("Allow Artifacts") and `liveArtifactsEnabled` ("Allow Live Artifacts").

*Which key is "Design systems"?*
That name belongs to `artifactsDesignSystemPlugins`. The similar `artifactsDesignSystemsEnabled` is "Allow design systems", also in Capabilities.

*Can persistent approvals for MCP write tools be configured?*
For MCP (Model Context Protocol) tools, the Connectors category has `mcpWriteToolsAlwaysAllowEnabled`, named "Allow persistent approvals for write tools". It is a separate key from `mcpPersistentAlwaysAllowEnabled`, named "Allow persistent tool approvals".

*Where are time limits for MCP tools set?*
Two Connectors keys apply. `mcpToolTimeoutSec` is the "MCP tool call timeout", and `mcpScheduledTaskApprovalLifetimeDays` is the "Scheduled-task tool approval lifetime".

*How does an administrator require signatures on desktop extensions?*
The key is `isDesktopExtensionSignatureRequired` ("Require signed extensions"). Whether extensions are allowed is the job of `isDesktopExtensionEnabled` ("Allow desktop extensions"). Both are Connectors keys.

*Which keys set up telemetry export to a collector?*
Export over OTLP (OpenTelemetry Protocol) is configured under Telemetry & updates with `otlpEndpoint`, `otlpProtocol` and `otlpHeaders`. "Collector authentication" maps to `otlpAuthMode`, and "OTLP headers helper script" maps to `otlpHeadersHelper`.

*What about attributes, tags and the export level?*
In that same category, use `otlpResourceAttributes` for "Resource attributes", `usageTags` for "Tags" and `otlpDesktopLogLevel` for "Desktop telemetry export level".